Pivot tables and filter views became available in the spreadsheets that Claude builds, along with more functions to use and room for larger sheets. Anthropic wrote in the Claude changelog, "You also get pivot tables, filter views, more functions, and room for larger sheets." The statement was part of its announcement of general availability for Claude Sheets.